**Reading a multi-message conversation in the Python Agent SDK**

Two responses take two read loops in the Python Claude Agent SDK, because a loop finishes as soon as it has delivered the next `ResultMessage`, which marks the end of a response. Ending a loop doesn't lose the conversation: context carries over between messages sent through the same `ClaudeSDKClient`. The pattern is to send with `client.query()` and then iterate a fresh `receive_response()` each time:

```python
questions = ["What does a message queue do?", "Shorten that to one sentence."]

async with ClaudeSDKClient() as client:
    for question in questions:
        await client.query(question)
        async for message in client.receive_response():
            if isinstance(message, ResultMessage):
                print(message.subtype)
```